**An annotated shell history: a new engineer's first afternoon with `ant`**

Below are the commands that one engineer typed into `ant`, the Anthropic CLI for the Claude API, with a note on each group.

```sh
ant --help
ant messages create --help
```

The first line printed the available resources. The second printed the flags of one subcommand. Both reflect the pattern that `ant` commands follow: `ant <resource>[:<subresource>] <action> [flags]`.

```sh
ant models list
```

The resource here is `models` and the action is `list`. No text scrolled past, because a list or retrieve command typed at a terminal with no `--format` opens `explore`, an interactive terminal interface (TUI). Versions before 2.17.0 treated `stream` commands that way too.

```sh
ant messages create --model claude-opus-5-6 --max-tokens 1024 --message '{role: user, content: "Hello"}'
```

That line sent "Hello" to Claude as a user message, naming `claude-opus-5-6` as the model.

```sh
ant beta:agents retrieve --agent-id agent_01...
ant beta:sessions:events list --session-id session_01...
```

Agents and sessions are beta resources, as are environments, deployments, vaults and memory stores, and all six sit under `beta:`. In the second line, `events` is a subresource of `sessions`. No header appears in either command, since `ant` attaches the correct `anthropic-beta` value on its own; `--beta <header>` exists for the case where that value must be overridden.

```sh
ant beta:worker poll --help
ant beta:environments:work stats --help
```

The team runs a self-hosted environment, so the engineer finished by reading about its work queue commands. `beta:worker` has the actions `poll` and `run`, and `beta:environments:work` has `stats` and `stop`. Between them, the two groups drive and monitor the queue.